**`AnthropicOkHttpClient.builder()` without `apiKey`**

`AnthropicOkHttpClient.builder()` creates the Anthropic Java client, and its `apiKey` method sends the key as `Authorization: Bearer <key>` in the SDK for Claude API version `2026-10-21`. When a proxy or gateway reads `X-Api-Key`, skip the `apiKey` call and set the header directly:

```java
AnthropicClient client = AnthropicOkHttpClient.builder()
    .putHeader("X-Api-Key", apiKey)
    .build();
```